`None` comes back when there is no file to copy; otherwise the file is copied under a UUID-prefixed name into a folder that lies beyond the directories Claude can edit. That is the behavior wanted from a pre-edit safeguard for the Claude API's text editor tool (`str_replace_based_edit_tool`). In Python, with `os`, `shutil` and `uuid` imported, the example function providing it is `backup_file(file_path, backup_dir)`:

```python
def backup_file(file_path, backup_dir):
    backup_name = f"{uuid.uuid4()}-{os.path.basename(file_path)}"
    if os.path.exists(file_path):
        return shutil.copy(file_path, os.path.join(backup_dir, backup_name))
    return None
```